Four complaints sit in the tracker for an HR policy assistant built on the Claude API. It reasons at length before stating a holiday date. It answered a tangled parental-leave question quickly and shallowly. In long chats, only the occasional turn is difficult. And one of the models that it calls never reasons unless told to.

These are the four cases in which adaptive thinking is worth adjusting. Adaptive thinking is Claude's per-request decision on whether to think and for how long, and it calls for tuning when there is long reasoning on requests that don't need it, a fast and shallow answer where care was needed, a conversation with only some hard turns, or a model that answers without thinking unless asked.

For the last case, the developer sets `thinking` to `{"type": "adaptive"}`. For depth, effort comes first as the main control, and prompt guidance follows.